**How to write a slash command that works on files**

These steps follow two examples, `/document` and `/compare-files`, from simple-commands.md in the command-development skill of the plugin-dev plugin (GitHub repository anthropics/claude-plugins-official).

1. Create a Markdown file in `.claude/commands/`. The file name becomes the Claude Code command, so `document.md` runs as `/document` and `compare-files.md` as `/compare-files`.

2. Name the expected files in the `argument-hint` frontmatter field. `/document` uses `[source-file]`, and `/compare-files` uses `[file1] [file2]`.

3. Reference the files in the body. The `@` syntax marks a file reference, and it combines with a positional argument as `@$1`:

```markdown
---
description: Generate documentation for file
argument-hint: [source-file]
---

Generate comprehensive documentation for @$1
```

The two-file command opens with "Compare @$1 with @$2".

4. Spell out what Claude should produce. `/document` asks for four parts: an overview, API documentation (signatures, typed parameters, typed return values, exceptions thrown), usage examples, and implementation notes on algorithm complexity, performance and known limitations. `/compare-files` asks for lines added, removed and modified; functional changes, meaning breaking changes, new features, bug fixes and refactoring; the impact; and recommendations for code review, testing and documentation.

5. End with the output format. `/document` requests Markdown suitable for project documentation, and `/compare-files` requests a structured comparison report.

6. Run the command with real paths:

```
> /document src/api/users.ts
> /compare-files src/old-api.ts src/new-api.ts
```